**For Claude Managed Agents, I figured web search would mean wiring in some outside service myself. Right?**

No. Web search is already part of the agent toolset, the set of built-in tools that a Claude Managed Agents agent uses in its sandbox. The toolset has eight members: bash, read, write, edit, glob, grep, web fetch and web search.

A research task shows how they combine. The agent can find pages with web search, pull their content with web fetch, save notes with write and revise them with edit. On a codebase, the same agent can turn to glob, grep, read and bash. None of those eight tools is one that you have to build.